Suppose you need the events that belong to one Managed Agents session and want them from a terminal. Events are nested under sessions, so the colon-joined path `beta:sessions:events` identifies them, `list` is the verb, and a flag supplies the session ID:

```sh
ant beta:sessions:events list --session-id session_01...
```

That line is one instance of the command structure shared across `ant`, the Anthropic CLI for the Claude API: `ant <resource>[:<subresource>] <action> [flags]`. The square brackets mark what can be left out, namely the subresource and the flags.